**Filtering usage and cost by Claude Science or Claude Meetings**

To narrow spending or usage figures to a single product with the Anthropic Python SDK, check which version introduced that product as a filter choice. Claude Science became one on 2026-12-18, in 2.23.0. Claude Meetings had become one on 2026-12-14, in 2.21.0, a release that also brought tags for chats and sessions. Each of these additions applied to the usage and cost reports and their product filter or tags.